`ttl` is an optional member of the `cache_control` object that a Claude API content block carries for prompt caching. It stands for time-to-live, meaning how long the cache entry lasts. Leaving `ttl` out yields the default of 5 minutes, and setting it to `"1h"` yields 1 hour. In the TypeScript SDK the two variants look like this on a content block:

```typescript
cache_control: { type: "ephemeral" },            // 5-minute TTL (default)
cache_control: { type: "ephemeral", ttl: "1h" }, // 1-hour TTL
```